Relay code on a server has two options when a browser request arrives: pass it along untouched, or build a fresh request to the Claude API. Building a fresh one is correct. An untouched request is handled as if a browser sent it, so it falls under the `anthropic-dangerous-direct-browser-access` header rule and under any organization or workspace setting that blocks browser requests. Both apply only when one header is present, a header that browsers add and server-side HTTP clients normally leave off: `Origin`.